**Questions developers ask about Claude Haiku 5.5**

*What kind of work is Claude Haiku 5.5 meant for?*
It suits high-volume, latency-sensitive jobs whose outputs you can check. Among the newest models Anthropic measured on Claude Platform (Haiku 5.5, Claude Sonnet 5.5, Claude Opus 5.5 and Claude Fable 5.2), it has the lowest cost and capability.

*How much accuracy does it give up?*
On the GPQA Diamond benchmark, Haiku 5.5 reached 85% accuracy. Opus 5.5 and Sonnet 5.5 each reached 91%. A correct answer from Haiku 5.5 cost roughly one twentieth of a correct answer from Opus 5.5 and roughly one tenth of one from Sonnet 5.5.

*At which effort level was that measured?*
At `medium`, which is Haiku 5.5's default. Effort is the setting that governs how much a model thinks, and its default is not the same everywhere. Opus 5.5 also defaults to `medium`. Sonnet 5.5 and Claude Fable 5.1 default to `high`, as does Fable 5.2 on the Messages API.

*Has it been measured as an agent?*
Yes. On a Claude Managed Agents set of 79 tasks, Haiku 5.5 at `medium` passed 93% of its attempts, and each passed attempt cost about $0.011 USD. That figure comes from a single run.

*Why are these costs quoted per correct answer or per passed attempt?*
Wrong answers and failed attempts are billed too, so cost per completed task is the right unit for comparing models, and the per-token price is not. The unit can also favor larger models: a more capable one may finish with less work and recover much of its per-token premium. Price Haiku 5.5 and its rivals this way on your own traffic.